**Putting a Zoom frame on screen with SDL2**

Getting a Zoom Video SDK frame onto an SDL2 window on Linux ends with a clear, a copy and a present, in the order shown below. Before those calls, the frame's three planes go straight into the texture: Y alongside `width`, then U and V alongside `width / 2`. In the Zoom plugin's guide `raw-data-vs-canvas.md`, the `SDL2VideoRenderer` class performs that upload inside `onRawDataFrameReceived` with `SDL_UpdateYUVTexture`.

```cpp
SDL_RenderClear(renderer_);
SDL_RenderCopy(renderer_, texture_, nullptr, nullptr);
SDL_RenderPresent(renderer_);
```